Amira handles tooling choices for a software consultancy, and she is writing a short note to colleagues about a plugin for building agents. One line of the note is meant to say how widely the plugin has been picked up, and she wants a published number instead of an impression.

The plugin is Agent SDK Dev, the Claude Agent SDK Development Plugin, and its listing on the Claude marketplace showed 66,631 installs. The figure appeared near the top of the listing, next to a link to view the plugin's source. In her note, Amira can give that number as the count that the listing showed, and describe the plugin as a development kit for building Claude Agent SDK applications in TypeScript and Python, from project scaffolding to verification against best practices.